**Before we commit: which clouds carry Resumable Messages, and under what terms?**

It's in beta everywhere it's offered, with the beta header `resumption-2026-10-08`. The platforms are the Claude API, Amazon Bedrock, Claude Platform on AWS, Claude Models on Google Cloud (both Anthropic managed and Google managed), and Microsoft Foundry.

Bedrock has two limits. The feature isn't available in AWS GovCloud, and on `bedrock-runtime` it works through InvokeModel only, not through Converse.

As for terms, Resumable Messages is provided under your agreement with Anthropic, such as the Commercial Terms of Service, together with the Beta Services section of the Service Specific Terms.